Async tools for Claude Managed Agents sessions (beta) work with a common core of eleven models on the Claude API, Claude Models on Google Cloud (Anthropic managed), and Claude Platform on AWS. The feature lets an agent respond while its tool calls run. The shared models are:

* Claude Fable 5.2, Claude Fable 5.1, and Claude Fable 5
* Claude Opus 5.6, Claude Opus 5.5, Claude Opus 5, and Claude Opus 4.8
* Claude Sonnet 5.6, Claude Sonnet 5.5, and Claude Sonnet 5
* Claude Haiku 5.5